**Q: I gave QuickDesign a real, slightly grainy selfie as my avatar and got back something glossy and fake-looking. How do I keep the original feel?**

When an avatar is supplied and the setting doesn't change, Claude's `quickdesign` skill says to edit the avatar instead of regenerating it. It explains that compose-style prompts to `nano-banana-2`, such as "Generate a creator-selfie scene...", render a fresh AI-look image that loses the original's lighting, grain and lo-fi authenticity. Use edit-style verbs, with `@Image1` labeling the avatar photo:

```
Edit @Image1: add ...
Take @Image1 as-is and only change ...
Keep every pixel of @Image1 except [region]
```

Don't re-list scene details the reference already shows. Also strip quality-upgrade words like "photo-realistic", "studio quality" and "8K", which the skill says trigger regeneration.